Code execution changes what the Compliance API's Delete file accomplishes for a Claude Enterprise organization. If a file was uploaded to a claude.ai chat with code execution on, the chat keeps a copy of the file for running code, and Delete file does not delete that copy. The copy goes only when each chat that uses the file is deleted. Delete chat does this, and it permanently removes the chat's messages and attached files as well.